**When Claude can't search the web from your runner**

A team moves its Claude Code self-hosted runners, the processes that execute cloud sessions on company hosts, over to its own AWS account for model requests, and afterwards Claude has no way to run a web search in those sessions. The provider explains it: Amazon Bedrock sessions don't have web search. Account for that loss before configuring Bedrock in a self-hosted environment, a public beta feature for Team and Enterprise plans.